Rosa maintains infrastructure for a logistics company, and her team already manages its Anthropic setup as code. She wants her configuration to read the existing Claude Tag Bundles so that nobody has to copy their details in by hand.

The Anthropic Terraform provider includes a data source for this, named `anthropic_beta_claude_tag_bundles`. It returns the Bundles in `items`, a read-only Attributes List. `terraform init` installs the provider from the Terraform Registry for any configuration that uses `source = "anthropics/anthropic"`, the only official source address.

```hcl
data "anthropic_beta_claude_tag_bundles" "all" {}
```

Both of the data source's arguments are optional, so an empty block is enough. Rosa then reads the list from `data.anthropic_beta_claude_tag_bundles.all.items`. The provider is in public beta, and Anthropic warns that breaking changes may require updates to her configuration.